The Apollo plugin for Claude Code and Cowork ships with three skills, each of which chains multiple Apollo APIs into a complete workflow:

```
/apollo:enrich-lead
/apollo:prospect
/apollo:sequence-load
```

The first returns a full contact card for one lead. The second produces a ranked table of enriched decision-maker leads. The third finds leads, enriches them and bulk-loads them into an outreach sequence in Apollo.io.